**Q: I finished my earnings analysis in Claude Cowork. How do I get it over to Excel without scrolling back through a long chat?**

End the Claude Cowork session by asking for a one-paragraph brief with the cell references. Then open the workbook and paste that brief into the Claude for Excel sidebar, which requires the add-in to be installed. A pasted brief can look like this:

```
Q4 print: rev $2.72B (beat), GM 45.7% vs my 42.4%.

Flag on Assumptions!C7 — FY28E GM at 43.0%, mgmt didn't guide past FY27. Walk me through C7, then build best/base/worst scenarios on the margin range.
```

This is tighter than hunting through the chat, and it points Claude for Excel at the specific cells in question.